**Reading the Evidence: Anthropic's Internal Research on AI-Assisted Engineering**

Anthropic's 2026 Agentic Coding Trends Report draws on the company's internal research to describe where productivity gains from AI come from. The findings can be read in three steps.

*Step 1: Separate time from volume.* Engineers reported two changes. Time spent per task category showed a net decrease, while output volume showed a much larger net increase. The report says this pattern suggests that AI raises productivity primarily through greater output rather than by simply doing the same work faster. Its examples of output are more features shipped, more bugs fixed and more experiments run.

*Step 2: Ask how much of the work is new.* About 27% of AI-assisted work consisted of tasks that wouldn't have been done otherwise. The report lists scaling projects, building nice-to-have tools like interactive dashboards, and exploratory work that wouldn't be cost-effective if done manually.

*Step 3: Look at the small fixes.* Engineers also reported fixing more "papercuts." The term refers to minor issues that improve quality of life but are typically deprioritized. AI made addressing them feasible.

These research findings appear within Trend 6, on software development economics, next to a claim of a different kind. As a prediction, the report says total cost of ownership will fall as agents augment the capacity of engineers, as project timelines get shorter, and as faster time to value improves return on investment. The output-volume pattern and the 27% figure come from internal research, whereas the cost decrease is a forecast.